A change to who receives a workspace's spend limit alert emails is logged in the Compliance API activity feed at `GET /v1/compliance/activities`. The logged entry can include an array of strings named `alert_emails` together with a `workspace_id`, but neither is guaranteed, since each is optional and nullable. The type string to match for these recipient updates is `workspace_spend_limit_alert_emails_updated`.